**Q: Surely read-only requests are fine from a limited sandbox, even with a key from a different org?**

Reads are restricted too in that case. In Claude Managed Agents (beta), a key owned by an organization other than the session's gets 403 from a `limited` cloud sandbox when it reads agents, sessions, environments or deployments. It also gets 403 when reading or archiving vaults or vault credentials, and when reading memory stores, memories or memory versions. The errors roll out in stages from December 14, 2026. By contrast, reading agents, sessions, environments, deployments, vaults or vault credentials with a key from the session's organization is unaffected.